Attaching a client code to a Zoom Phone call record falls under an update scope, going by the table of granular OAuth scopes in the partner-built Zoom plugin for Claude. The scope is `phone:update:call_log` with either an `:admin` or a `:master` suffix, giving `phone:update:call_log:admin` and `phone:update:call_log:master`. Two endpoints are listed with this pair, Add a client code to a call log and Add a client code to a call history.